Getting an answer out of a slow Claude API task while also making sure the task ends takes two mechanisms. A hard cutoff by itself terminates the work with no answer delivered. A count that the model can see lets it pace itself, but such a count has no effect on a stalled call. The best results come from combining the visible count, called a signal, with the enforced cutoff, called a stop, for example elapsed time plus a task timeout.